An events agency has two wishes for the documents it gives Claude. Pub-quiz answer sheets should lapse after 30 minutes, and wedding run-sheets should last six months, with an extension if the date slips.

The setting involved is `expires_in_seconds`, passed to `client.files.upload` in the TypeScript SDK for Claude Platform's Files API (SDK 0.119.0 or later, no beta header). It takes a whole number of seconds from 3,600 (1 hour) to 7,776,000 (90 days), counted from the upload.

Neither wish fits that range. The shortest lifetime for a quiz sheet is `expires_in_seconds: 3600`. Six months exceeds 90 days, and the value can't be altered after upload, so extending is impossible; a run-sheet uploaded without an expiry persists until it is deleted. A message referencing an expired file fails, and expiry isn't a guaranteed-deletion control.